**When Electron Meeting Embed applies**

Electron Meeting Embed, a use case in the partner-built Zoom plugin for Claude (anthropics/knowledge-work-plugins repository), lists three situations under "When to Use." The developer ships a desktop app with Electron. The app needs native-like meeting controls within its workflows. It also needs meeting modules beyond basic join/leave, and the plugin names four of these: recording, participants, share and raw data.